# Design note: timing, failure and lifetime of Claude Code hooks

Several optional fields control how long a Claude Code hook runs, whether it blocks, and what follows a failure. Some work on all handlers and some are specific to certain types.

**Available on every type.** Besides the required `type` (`"command"`, `"http"`, `"mcp_tool"`, `"prompt"` or `"agent"`), any handler can set the `if` filter, `timeout` in seconds before cancellation, `statusMessage` for the spinner text shown during the run, and `once`.

**Background execution.** A command hook with `async: true` runs in the background and doesn't block. With `asyncRewake: true` it also runs in the background, and an exit code of 2 wakes Claude. Claude then sees the hook's stderr as a system reminder, or its stdout when stderr is empty, and can react to a long-running failure. The `Interrupt` event ignores both fields.

```json
{
  "type": "command",
  "command": "/path/to/run-tests.sh",
  "asyncRewake": true
}
```

**Failure policy.** A command hook can set `onFailure` to `"continue"` or `"block"` to decide whether the action that triggered it goes ahead when the hook fails. The field requires Claude Code v2.1.295 or later.

**One-time hooks.** `once: true` counts only in skill frontmatter, where it allows Claude Code to remove the hook after a successful run. On a tool event, match a single tool name such as `Bash`. The hook returns on the next matching event if a synchronous run failed, timed out or exited with code 2. On v2.1.359 or later, a JSON block or deny decision from a `command` hook has the same result.